A two-person advisory firm keeps its client files in Dropbox, and the partner who handles operations wonders whether the firm has to move everything to another service before trying Anthropic's Claude for Financial Advisors plugin in Claude Cowork. She has heard colleagues mention Google Drive and assumes it might be the expected choice.

No move is needed for that reason. The plugin ships a connector for each of four example document stores, meaning the places a firm may keep its files: Google Drive, Box, Dropbox and Microsoft 365. Any one of them can be the firm's document store. The plugin's file partials/connectors/storage-examples.md states that the list "gives examples, not a preference," so Google Drive appearing first does not rank it above the others. Her firm can keep its files in Dropbox and use the Dropbox connector that comes with the plugin.